**Q: My cleanup job sent the same Claude Tag channel removal twice and the second call returned 404. I take it that's expected after a successful first call?**

Yes. With Remove Slack Channel in the Claude Tag beta API (`DELETE /v1/organizations/claude_tag/slack_channels/{id}`), the channel's identifier returns 404 as soon as the first request returns, even though sessions, memory and other data are deleted afterwards in the background. A repeated removal therefore gets 404. Your job should also expect 400 for two kinds of channel: a group direct message, and a channel that holds configuration that the Claude Tag API does not manage.